**Finding out which permissions a role has**

To see the permissions attached to an organization's role-based access control (RBAC) role, send a GET request to /v1/organizations/rbac_roles/{rbac_role_id}/permissions. The entries come back as `BetaRBACRolePermission` items inside a `SyncPageCursor`. Python code using the Anthropic SDK makes this request through the `permissions` resource nested under roles, with the beta method `client.beta.organization.rbac_roles.permissions.list(rbac_role_id, **params)`.

```python
# client: an SDK client; params: request parameters
roles = client.beta.organization.rbac_roles
role_permissions = roles.permissions.list(rbac_role_id, **params)
```